If you set up organization webhooks (a Claude API beta that delivers events about your organization to a URL) in the Claude Console, keep in mind that the Console handles endpoints for only some event types. The programmatic route for registering an endpoint and managing it afterward is the Admin API, with requests sent under `/v1/organizations/webhooks`.